A grant writer named Adaeze hesitates to speak her instructions to Claude in Word. She pictures talking for a full minute and only afterward discovering what was captured. Dictation in Claude for M365, the feature for speaking prompts instead of typing them, doesn't make her wait. After she clicks the microphone icon in the chat input, the transcribed words appear in the composer in real time, while she is still talking. The composer is the box that holds the prompt before it is sent, so Adaeze can read along as each phrase arrives. This live display applies in Claude for Excel, PowerPoint, Word, and Outlook. Dictation is limited to the desktop versions of those applications and to organizations that use direct Claude authentication rather than a third-party platform.